`/reload-plugins` is the Claude Code command that reloads plugins inside a running session. A session works with the plugin set it loaded at startup or at its most recent reload. Run the command after you install, update, enable, or disable a plugin anywhere outside the `/plugin` panel:

```text
/reload-plugins
```

Starting a new session is the alternative way to pick up the change.